**Troubleshooting Claude Code: surface, provider, and machine mismatches**

**Symptom: you cannot find scripting or the Agent SDK in Desktop or an IDE extension.**
Both are CLI-only. Desktop and the IDE extensions trade some CLI-only features for visual review and closer editor integration. Switch to the Claude Code CLI, which has the full feature set and is the best fit for terminal workflows, scripting, and remote servers.

**Symptom: computer use is missing from the CLI.**
Check two conditions. Computer use, the feature that lets Claude open apps and control your screen, is offered in the CLI on macOS, and it requires a supported plan.

**Symptom: your third-party provider works in the CLI, but you don't know how to use it from Desktop.**
Third-party providers work in the CLI, in VS Code, and in JetBrains, which runs the CLI in the IDE's terminal. Desktop follows other paths. It can connect through an LLM gateway. To run its Code tab on a supported cloud provider, for example Amazon Bedrock or Claude Platform on AWS, use Claude Desktop on 3P.

**Symptom: the code you need is on a remote machine.**
There are two fixes. You can run the CLI on that machine. You can also use an SSH session from Claude Desktop:

1. Add an SSH connection.
2. Start a session from the **Code** tab.
3. Pick the remote machine.

Any machine that you can log in to with `ssh` qualifies, such as a dev box or a cloud VM. An SSH session is also a good match for tasks that can keep running once your laptop is closed.